Months after cloning a ticketing demo, a workshop instructor worries that every sample concert will now be in the past and the exercises will break. The entertainment demo in the anthropics/commerce-agents repository handles this at startup. Its fixture shows, the sample data that the mock backends load, are dated as of `dates_anchored_to` in `catalog.json`. At boot, `shift_event_dates` in `api/mock_ticketing.py` moves the shows forward by whole weeks so that they stay ahead of the clock. The pacing book and the order lines that name those shows move with them. Since the shift is in whole weeks, a show keeps its day of the week, and a sample prompt about The Headliner's Friday night still refers to a Friday.